A comic book cataloguing tool has only ever called Opus. Its developer wants a side-by-side trial of other Claude families on the same task, turning collectors' notes into fixed-shape JSON, and needs to know which IDs belong in the test script.

Schema-following JSON on the Claude API is structured outputs, and it extends beyond Opus and Sonnet to three more families:

```python
fable = ["claude-fable-5", "claude-fable-5-1", "claude-fable-5-2"]
mythos = ["claude-mythos-preview", "claude-mythos-5", "claude-mythos-5-1", "claude-mythos-5-2"]
haiku = ["claude-haiku-4-5-20251001", "claude-haiku-5-5"]
```

In Python, each ID goes in the `model` argument of `client.messages.create`, with the schema under `output_config`. The older Haiku ID carries a date, and the others don't. When comparing failures, the developer should remember that some causes of schema problems differ on Claude 5.5 and earlier models.